The `global.` prefix, added to a base model ID, sends a Claude request on Amazon Bedrock (`bedrock-runtime`) to the global endpoint, which routes dynamically for maximum availability. This Python example calls Claude Opus 4.6 with the `AnthropicBedrock` client. For models numbered 4.6 or lower, install the SDK with `pip install -U "anthropic[bedrock]<2"`.

```python
from anthropic import AnthropicBedrock

client = AnthropicBedrock(aws_region="us-west-2")

message = client.messages.create(
    model="global.anthropic.claude-opus-4-6-v1",
    max_tokens=256,
    messages=[{"role": "user", "content": "Hello, world"}],
)
```

TypeScript imports `AnthropicBedrock` from `@anthropic-ai/bedrock-sdk` and passes `awsRegion: "us-west-2"` to the constructor.